**Q: I've been handling Claude API streams on the assumption that every content block starts empty and gets filled in by deltas. Is that safe?**

It isn't, because not every block has deltas. Some arrive complete in the `content_block_start` event: `redacted_thinking` blocks, server-tool results and MCP tool results all do. Others arrive as a placeholder followed by a single delta, and compaction is the example of that pattern. The CLAUDE.md contributor file of anthropics/anthropic-sdk-typescript, which lists these cases among the rules the Claude SDKs share, also notes that new block types keep appearing. Its instruction to contributors is therefore to default to passing a whole block through.